`InvokeModel` and `Converse` are the Amazon Bedrock APIs served by the `bedrock-runtime` endpoint. To reach Claude Sonnet 5.6 through either one, pass `global.anthropic.claude-sonnet-5-6` as the model ID. Its `global` prefix allows AWS to route the requests worldwide. That string is specific to Bedrock: Claude Platform on AWS is a separate platform and identifies the same model as `claude-sonnet-5-6`, with nothing in front.